**Reference guide: what can delete data in an EFS customer bucket?**

The Amazon S3 bucket that Anthropic's CloudFormation template builds for Enterprise Frontier Safeguards (EFS) on Claude Platform has versioning enabled. Two kinds of delete therefore matter: a soft delete with `s3:DeleteObject`, and a permanent delete of a version with `s3:DeleteObjectVersion`. The answer depends on the folder. Role names below contain `RoleDigest`, the stack's 20-character identifier.

**Under `slab/` or `safeguards-data/slab/`:** no request can permanently delete a version while the bucket policy statement `NobodyHardDeletesSlabVersions` stands. It applies to principal `"*"`. Lifecycle rules do still remove versions there. The role `anthropic-efs-${RoleDigest}-maintenance` can soft-delete objects.

**Under `media/` or `safeguards-data/media/`:** maintenance can soft-delete here as well. Permanent removal by Anthropic goes through `anthropic-efs-${RoleDigest}-media-erasure`, the role of the media purge. Its policy has two grants, `s3:ListBucketVersions` limited to those prefixes and `s3:DeleteObjectVersion` on them, and the role can do nothing beyond that.

**Under `slab-manifest/` or `safeguards-data/slab-manifest/`:** maintenance reads, writes and soft-deletes. As in the other folders, it never removes an object version.

**Under `verify/` or `safeguards-data/verify/`:** the role `anthropic-efs-${RoleDigest}-verify` writes, reads and deletes test objects, including their versions, for "Test setup" and later checks.

**When the goal is an empty bucket:** remove `NobodyHardDeletesSlabVersions` first. Deleting the CloudFormation stack does not do this for you. The policy resource, `RetentionBucketPolicy`, is set to `DeletionPolicy: RetainExceptOnCreate` and `UpdateReplacePolicy: Retain`, so it outlives the stack.